**Q: What actually changes when I move the effort level up or down on Claude Fable 5.2? Just the thinking?**

Thinking is one of four things it governs. On Claude Fable 5.2, effort determines how much the model thinks, how many tool calls it makes, how long each turn takes, and how many tokens it consumes. An agent run at a different level can therefore differ in its tool use, its turn time, and its token count.

There are five levels, from lowest to highest: `low`, `medium`, `high`, `xhigh`, and `max`. Because the setting reaches that far into behavior, tune it alongside your prompt rather than picking a level once and adjusting only the wording afterward.